Custom roles on Claude Enterprise plans need their own permissions for Claude Design in Claude, in addition to the organization's settings. The role editor lists these permissions under Artifacts, which lets an organization turn on artifacts for just the people who use Claude Design. A design system can't move from standalone Claude Design if its owner's role doesn't include design systems. Custom roles control who can create and move design systems, but they don't hide design systems shared with everyone in the organization.